Three tasks in handling a Data Subject Access Request (DSAR) stay outside the drafting skill's hands. Running the system queries falls to a human or a connected tool, guided by a checklist. Close calls on exemptions are flagged so that a lawyer decides them. Sending is left to a human, who reviews the draft first. These are the stated limits of the dsar-response skill in the privacy-legal plugin of Anthropic's claude-for-legal repository.